A formulation scientist who has spent her career on antibodies joins a miniprotein project and reaches for her familiar checklists of warning signs.

The thresholds reference of Anthropic's binder-gauntlet skill lists antibody developability flag sets for orientation only, because they are calibrated on clinical IgGs and do not transfer to other folds. It names two. Jain et al. (PNAS 2017) examined 137 clinical-stage monoclonal antibodies (mAbs) in 12 biophysical assays, and approved mAbs carried the fewest flags. The Therapeutic Antibody Profiler (Raybould et al., PNAS 2019) was built on 242 clinical-stage Fvs, the antibodies' variable fragments. Its five guidelines cover:

1. total CDR (complementarity-determining region) length
2. CDR-vicinity surface-hydrophobicity patches
3. positive-charge patches
4. negative-charge patches
5. Fv charge symmetry

She can use these sets to orient herself, but not as pass marks for a miniprotein.